**We see plenty of priority traffic in usage, yet the cost numbers barely move. Shouldn't cost track tokens?**

Token cost doesn't appear for requests your Priority Tier commitment covers. In the Usage and Cost Analytics API (beta), those requests show up on `GET /v1/organizations/analytics/usage` with `service_tier: "priority"`. On `GET /v1/organizations/analytics/cost`, they contribute zero token cost to both `amount` (the discounted cost) and `list_amount` (the list-price cost), because the commitment pays for them.

The commitment fee itself is billed separately and isn't in this data. A report of total spend built only from the cost endpoint will therefore miss that fee. To see how many tokens ran under the commitment, group the usage endpoint by `service_tier` and read the `priority` row.